Nobody at the furniture marketplace withdrew the sign-off, and its end date was weeks away. Yet after an admin edited the related Claude setting, the developer's tracker found that the sign-off no longer applied.

This is how attestations work in Security posture, the claude.ai page that compares an organization's settings with Anthropic's recommended controls. An attestation is a person's recorded statement about a control. On an automatic control (one rated by a check) or an information-only control (reported but not rated), a change in the control's current value, `current_value`, ends the attestation. On some automatic controls, an accepted risk (`accepted_risk`) also ends once the check passes.

The tracker should treat a settings change as a possible end, alongside clearing, changing, and expiry. The Compliance API Activity Feed records automatic endings only sometimes, so an event may never arrive.